**I'm drawing a decision tree for the model check in our Amazon Bedrock ZDR setup. How many branches does it need?**

Three. The check is the request under "Check a model's effective mode and allowed modes" in AWS's data retention guide, and only the `bedrock-mantle` endpoint has it. Run it before you set the retention mode to `none` for zero data retention (ZDR).

- **`allowed_modes` includes `none`:** your account can use the model with ZDR.
- **`allowed_modes` doesn't include `none`:** keep the current mode and contact your Anthropic account team.
- **The model isn't found:** it might be offered only on `bedrock-runtime`, so send it a test request after you set the mode.

Add one gate above the tree. If the account or project serves Claude Fable, don't change the mode, since `none` can block it. Contact your account team instead.